Ship is the built-in Claude Code plugin that supplies `/ship` and `/steward`, the commands for opening a pull request and for watching an open one. When a message such as `/ship comes from the built-in plugin Ship` appears, first remove any setting that it names, such as `disableBundledSkills`. Then, in a terminal session on Claude Code v2.1.359 or later, run `/plugin` and turn on **Ship** on the **Built-in** tab. If your organization turned the plugin off, ask your administrator.